**I'd rather not keep a long-lived API key on my dev machines. Can the `ant` CLI for the Claude API sign me in some other way? One of those machines is a remote box I reach over SSH, with no browser.**

Yes, use an OAuth profile, which leaves you with no static key to manage. Running `ant auth login` launches a browser, trades the sign-in for a short-lived token, and saves the result as a profile on disk.

The remote host needs one extra flag:

```sh
# On your laptop
ant auth login

# On a remote host that has no browser
ant auth login --no-browser
```

With `--no-browser`, `ant` prints the authorize URL rather than opening it, then accepts the code that you enter back in the terminal.